**Error handling that expects a location in the message**

Code that parses Claude's oversized-image rejection to find the offending block will sometimes find no location to parse. The message for a URL or file ID image starts directly with the dimensions text, because those images are checked once their bytes are fetched and the error leaves the image unidentified. An image embedded as base64 is different: its rejection under `"oversized_image": "error"` (a `transformations` value on the image block of a Messages request) opens with a position prefix.

```text
messages.0.content.0: image dimensions 1920x1080 exceed the maximum image size of a model named on this request and would be downsized to 1456x819; scale the image to at most 1456x819 or set the image's oversized_image setting to "downsize"
```